Programmatic tool calling, the Claude API feature that lets Claude call your tools from code in a code execution container, brings two benefits. Workflows that involve multiple tools finish with lower latency, since a model round trip isn't needed for every call. Token consumption also falls, because the code Claude writes can filter or process the data that tools return before any of it enters the model's context window.